**A tool loop response with no reasoning block**

A developer running a weather agent on the Claude API might see reasoning ahead of the `get_weather` call and then a plain text answer after the result arrives. The reverse can happen too: a direct call, followed by reasoning about the result. Both patterns are normal on Claude models using adaptive thinking, because the need to reason is judged separately for every request in the loop. Code that parses these responses therefore shouldn't assume that a `thinking` block is present at either position.